**Using a different location for Managed Agents memory on a Mac**

You can place the `memory` directory somewhere of your choosing when preparing a macOS host for self-hosted Claude Managed Agents memory stores, a Claude API beta. The `mnt` line in `/etc/synthetic.conf`, which tells macOS where `/mnt` points, must then carry your chosen path. An alternative location is untested. Anthropic's testing used the `ant` CLI worker on macOS 26.7.1 and covered one path only, `/System/Volumes/Data/mnt`.